Hamid freelances for a nonprofit and wants Claude to run inside the GitHub workflows of its donation site. He has started hunting through repository settings, trying to work out which app to add and where a key should be stored.

Claude Code has a guided route for this. Setup of the Claude Code GitHub Action, `anthropics/claude-code-action@v1`, which runs Claude on PR comments, scheduled jobs and other GitHub events, starts inside Claude Code with a slash command:

```
/install-github-app
```

The command walks Hamid through installing the GitHub app and setting the Anthropic API key secret on the repo. It requires repo admin. If the nonprofit has given Hamid less access than that, he needs admin rights first, or someone who has them runs the command. A workflow file that uses the action comes afterwards.